# Worked example: from signature request to visible video in the Zoom Video SDK

A developer is building a web app on the Zoom Video SDK with guidance from the Zoom plugin's `build-zoom-video-sdk-app` skill (anthropics/knowledge-work-plugins). The app touches all four key concepts: a Session (a video session, not a meeting), a Topic (the session identifier, any string the developer picks), a Signature (a JWT for authorization) and a MediaStream (control of audio and video streams).

The first task is getting the signature, whose endpoint has to be reachable from the frontend without CORS issues. The page is served over HTTPS, so calling an HTTP API from it would be mixed content, which the skill warns browsers will block. The developer takes the recommended route, a same-origin proxy in Nginx:

```nginx
location /api/ {
    proxy_pass http://YOUR_BACKEND_HOST:3005/api/;
    proxy_http_version 1.1;
    proxy_set_header Host $host;
}
```

The frontend can now use a relative URL:

```javascript
const response = await fetch('/api/signature', { ... });
```

The alternative would have been CORS configuration on an Express.js backend, `app.use(cors({ origin: ['https://your-domain.com'], credentials: true }))`, with the app's own domain substituted.

After joining and obtaining the media stream as `stream`, the developer starts the camera and displays it. The skill specifies `attachVideo()` for this and says not to use `renderVideo()`.

```javascript
import { VideoQuality } from '@zoom/videosdk';

await stream.startVideo();
const element = await stream.attachVideo(userId, VideoQuality.Video_360P);
container.appendChild(element);
```

`attachVideo()` hands back an element that the app itself adds to the DOM. When the video is finished, `await stream.detachVideo(userId)` detaches it.